Two SWE-bench Pro numbers for Claude Opus 5.5 sit side by side in a procurement spreadsheet at a library-catalog software vendor, and they disagree. The developer who copied them suspects a typo. One came from the Claude Opus 5.5 system card and the other from Anthropic's cost-and-score measurements for Claude Platform.

These are different experiments. Anthropic's cost measurements on this coding benchmark draw on a 482-problem subset, selected for compatibility with Anthropic's evaluation harness. The system card results come from runs at the `max` effort setting on a different problem set, so the two are not comparable. Subset scores are not comparable to the public SWE-bench Pro leaderboard either.

The developer should split the spreadsheet by origin, compare subset figures only with other subset figures, and confirm the model choice on the vendor's own coding tasks.